**Q: I'd love my gateway to route on a prompt argument the way it does on a tool argument. Can I mark MCP prompt or resource inputs for header mirroring too?**

Not under SEP-2243 (created 2026-02-04, Final), the Model Context Protocol's Streamable HTTP header design. Its `x-mcp-header` annotation, which mirrors parameters into custom HTTP headers, covers only `tools/call`. A `prompts/get` request defines arguments as a simple `{name, description, required}` array with no JSON Schema extensibility. A `resources/read` request takes only a `uri`, which the `Mcp-Name` header already exposes. Extending custom mapping to them would mean adding `inputSchema`-style definitions to resources and prompts, a larger specification change that the SEP notes only as a potential future extension. The current MCP specification shows any later changes.